Checking facts, questioning reasoning and noticing missing context are three discernment habits that come from the AI Fluency framework. In practice they mean identifying the claims worth verifying and what to verify them against, finding the logical steps a user might want justified, and surfacing whatever an answer assumed because the user left it unsaid. One Claude skill in the anthropics/skills GitHub repository is built to demonstrate these habits by example and to avoid lecturing the user on them. Its name is discernment-nudge.